Designers who want Claude's help with critique, managing a design system, UX writing, auditing accessibility, synthesizing research or handing work off to developers can find those workflows in one add-on for Claude Cowork. Its scope begins at early exploration and ends at pixel-perfect specs, and its purpose is to speed that work up. The add-on is the Design plugin.